A developer maintaining a tax-preparation chatbot copies a tool entry with the type `advisor_20260301` from a colleague's prototype. Her shared HTTP client sends only the headers that her web search setup needed, and she wants to know what else must change before she ships.

That `type` string identifies the advisor tool on the Claude API. It is a server tool, so it runs on Anthropic's infrastructure and her application has nothing to execute. Unlike web search, which needs no beta header, the advisor tool requires one. She adds it to every request that lists the advisor tool in `tools`:

```
anthropic-beta: advisor-tool-2026-03-01
```

The two strings are easy to mix up. `advisor_20260301`, with an underscore, is the tool's `type` in the request body. `advisor-tool-2026-03-01`, with hyphens, is the beta header value.